**Q: I'm new to the browser tools in Claude's beta Messages API. Is there a way to locate something on a page just by describing it in words?**

Yes, that is the job of the `find` tool. Its required input is `query`, a string holding a natural-language description of the element or elements you want, such as "search bar" or "add to cart button". You can also pass an optional `tab_id`. The tool returns up to 20 matches, along with element references. An element reference is an identifier such as `"ref_7"` that later actions, including `left_click` and `scroll_to`, accept as a target. The `input` for a `find` call can be as small as this:

```json
{ "query": "add to cart button" }
```